**Can a second model write the summary?**

A team running an agent on Claude Opus 5.5 may want another model to do the summarizing. Before switching, it should confirm that the summarizer has preserved thinking, the signature check that ties thinking to its conversation. Kept turns hold on to valid reasoning only while all compaction requests since that reasoning was generated used such a model. Threshold compaction offers no choice here, because it summarizes with the request's own model. Naming a different supported model is possible with the Claude API's on-demand compaction, the `compact-2026-09-04` beta.